**I'm fairly new to this and building a training sim in Unreal that students would attend over Zoom. What does Claude's Zoom plugin outline for that sort of project?**

The matching case is the training/education simulation scenario in the Unreal Meeting SDK skill, part of the partner-built Zoom plugin in Anthropic's knowledge-work-plugins repository. It has three parts. Learners join via an Unreal experience. The session controls and overlays are simplified in Blueprint, the Unreal layer that the skill associates with low-code UI work. Finally, a fallback path exists for cases where the wrapper or API differs across versions, so the design accounts for those version differences.